# Which Rootly Component Fits the Job? A Decision Guide

The Rootly plugin, available in the Claude plugin marketplace, bundles components for different incident-management needs. The situations below point to five of them.

**A deployment is coming and you want to know what it could affect.** Turn to `deploy-guardian`, the deployment safety specialist. It analyzes blast radius, meaning the reach of a change's effects, checks downstream dependencies and plans coordination across teams.

**Stakeholders need a short account of one incident.** Choose `brief`. It produces a concise stakeholder brief in the form of an executive summary, covering the key details, the impact, the timeline and where the incident currently stands.

**You have a question and would rather ask it in plain words.** `ask` accepts natural language questions about incidents, on-call, services and reliability data. It converts each question into Rootly API calls and replies with structured answers.

**You want to take a colleague's on-call shift.** Use `cover`. It shows the upcoming shifts on a team or schedule, and you pick one. It then creates an override that puts you on that shift. This is a write action, and the override is created only once you have given explicit confirmation.

**The same kinds of incidents keep returning.** `retro-analyst` is the reliability pattern analyst. It supports retrospectives, groups recurring incidents into clusters and offers recommendations for systemic improvement.